**"Your organization requires approval for this tool"**

A Claude Code prompt with the reason `Your organization requires approval for this tool` returns on each call to that claude.ai connector tool. Switching the permission mode to `bypassPermissions`, `auto` or `acceptEdits` won't remove it, nor will a matching allow rule, and in the terminal your answer can't be saved. The cause is that your organization set the tool to `ask` in its connector tool controls. This behavior doesn't apply in the desktop app's local and SSH sessions, which `ask` doesn't reach.